Two labels in Claude Code refer to one clipboard setting. **Always copy full response** is a choice in the picker that `/copy` displays, and **Skip the /copy picker** is an option in `/config`. Choosing the first one writes `true`, after which the picker stops appearing and each `/copy` takes the entire response. The global config key behind both is `copyFullResponse`, kept in `~/.claude.json`.